**FAQ: where a resumption token works on Google-managed Claude**

Resumable Messages is a beta feature (header `resumption-2026-10-08`) in which a stopped response can return a resumption token, and a later request sends the token to continue the turn. These answers cover Claude Models on Google Cloud (Google managed).

**Can my staging project start a turn and my production project finish it?**
No. In general, only the organization and workspace that received a token can use it. On the Google-managed offering, the Google Cloud project stands in for both. The resuming request has to come from the project that got the token, within the token's 24-hour lifetime.

**Can I queue resuming requests in a batch prediction job overnight?**
No. A request inside a Google Cloud batch prediction job can't send a resumption token.

**Can a batch prediction job at least produce tokens for online requests to pick up?**
It can't do that either. Requests in such a job aren't given a token. A turn that should be resumable needs to run outside batch prediction from start to finish.

**`thread` is one of the fields a resuming request may change. Can I use message threads here?**
Message threads aren't available on this platform. Turning Resumable Messages off doesn't bring them back, and turning it on doesn't add them.

**A colleague on Google Cloud worries about a 30-minute cutoff. Is that my concern?**
That rule belongs to Claude Models on Google Cloud (Anthropic managed), a separate offering where Resumable Messages is also in beta. A request there can end after 30 minutes without a token. The Google-managed offering has its own rules: the project scope, batch, and thread limits above, plus request rules that apply when prompt caching is in use.